Two groups report to the head of research at a pension fund. One wants structured access to data. The other chases open questions and can't predict which data it will need. She assumes she must pick one tool and disappoint half her staff.

She doesn't have to choose. The Claude marketplace listing for the plugin S&P Global - Adaptive Retrieval says it can be used alongside S&P Global - Deterministic Retrieval "for teams that need both structured and flexible data access."

Adaptive Retrieval covers the flexible side. It is designed for open-ended, complex workflows where the data path isn't predefined: a user submits a natural language query, and the system routes dynamically across S&P Global data sources and assembles cited results. Since her department needs both kinds of access, she can have it use S&P Global - Adaptive Retrieval and S&P Global - Deterministic Retrieval together.